**I'm tracking spend on the advisor in the computer-use-best-practices quickstart. Is caching worth it on that side, and where do its tokens show up?**

The field `advisor_caching` in this claude-quickstarts demo controls prompt caching for the advisor, the more capable model that the executor model can consult through the experimental advisor tool. According to the README, advisor-side caching breaks even at roughly three advisor calls per conversation, which is why the `"5m"` default suits an agent loop.

For tracking, look at the `[usage]` line printed each turn. It gains one extra row for each advisor call, showing the advisor model's tokens. Those tokens are billed separately from the executor's.